A team that first entered OAuth URLs on its connector may later decide to publish tunnel hostnames in the metadata documents of its authorization server and MCP server. In Claude Enterprise, editing those documents isn't the whole job for such a connector on an MCP tunnel. An Owner has to delete it and create it anew without the URL-holding setting, and members must then reconnect. This is the path from **Tunnel OAuth configuration** to split metadata.